Marta runs a shared Linux build server at a small game studio. A contractor has finished, and she deleted the Claude Code files from his home directory on Friday. On Monday they were back.

The contractor had used Claude Desktop's SSH sessions, which run Claude Code on a remote machine. For those sessions, Desktop installs two programs for the user it logs in as: Claude Code and a helper, the `server` process. Desktop installs both programs again the next time it connects, and it can reconnect on its own, without anyone clicking anything.

So the first step in removing these programs from a Linux or macOS remote machine for one user happens away from the server. Marta should have the contractor quit Claude Desktop on every computer he connects from. After that, she can end the processes and delete the files on the server.